`"drop_block"` is the non-default value of `prefix_mismatch_behavior` on Claude Fable 5.2, and it requires the `thinking-binding-controls-2026-08-01` beta header. When thinking blocks no longer match the `system` prompt, `tools` or messages before them, this value discards the affected blocks and lets the request continue without that reasoning. It is meant as a stopgap while the offending edit gets fixed, since dropping blocks can raise output tokens. The default, `"error"`, is the one to keep in production if a mismatch can only indicate a bug in your code.